**A last whole-document pass before testing**

Coherence, flow and completeness are the three qualities Claude is asked to review across a finished draft before it goes to a test reader. The pass happens only when every section has been both drafted and refined, and it produces Claude's final suggestions. The user then chooses between further refinement and Reader Testing, in which a Claude instance without the conversation's context checks the document. This handoff is prescribed by the doc-coauthoring skill in Anthropic's anthropics/skills GitHub repository.